**Prompt review: a due-diligence request for Claude Opus 5.5**

Draft under review, sent with a biotech company's files attached:

> Analyze this company and tell me what you think.

**Comment 1: no decision is stated.** Claude should know what the analysis feeds. "I'm evaluating this company ahead of its Phase III readout" anchors the work.

**Comment 2: the documents are unnamed.** List what Claude will work from: the 10-K (annual report), 10-Q (quarterly report), proxy, trial protocol and patent filings.

**Comment 3: no deliverables are specified.** From those files Claude can build an integrated research memo, a downloadable financial model, an interactive scenario dashboard and a patent cliff timeline. Say what you expect back, for example "Produce a research memo and a downloadable model." Decision, documents and deliverables make a template that suits any company.

**Comment 4: leave room for what you haven't thought of.** Opus 5.5 gets through more of an analysis before it asks for direction. An open instruction such as "flag anything that changes the investment thesis" often brings up findings that the user did not know to look for.

**Comment 5: plan a second round.** The first memo is where the work starts and is not the finished product. Test its valuation with a follow-up:

> Rerun the scenario summary with a higher discount rate and a lower probability of success. Which scenario boundaries move the most, and at what inputs does the mid-range case stop holding?

**Comment 6: "what you think" asks for the wrong thing.** Claude is a research tool, not a financial advisor. Its projections follow from your documents and assumptions and may differ from real outcomes, so consult a qualified financial professional before investing.